**`endSession()` in the Zoom Cobrowse SDK**

`endSession()` ends the current cobrowse session in the Zoom Cobrowse SDK. It is one of four methods documented by the Cobrowse SDK API reference in the partner-built Zoom plugin of Anthropic's `knowledge-work-plugins` repository, alongside `startSession()`, `pause()` and `resume()`. The reference calls it with `await` and no arguments on `cobrowse`, the object created by `new ZoomCobrowse(config)`:

```javascript
await cobrowse.endSession();
```